An infrastructure engineer at an online retailer tidies up an agent's model settings in Terraform and drops the line naming the region where inference runs. She assumes the earlier choice will stay in place.

It will not. In the Anthropic Terraform provider (public beta), `model.inference_geo` on the `anthropic_beta_agent` resource sets the geographic region for model inference for a Claude Managed Agents agent. On update, `model` is replaced as a whole object, so omitting `inference_geo` clears it. Once it is unset, requests fall through to the workspace's `default_inference_geo`.

To keep an agent-specific region, she leaves `inference_geo` in the `model` block on every update. Removing it is the way to follow the workspace default. This differs from the neighboring `effort` and `speed` fields, which keep their current values when removed from the configuration, until the model `id` changes.